**On `claude-sonnet-5-5`, how do I get the answer without reasoning in front of it? Leaving out `thinking` didn't do it.**

Omitting the parameter has the opposite effect: Claude Sonnet 5.5 uses adaptive thinking by default, so Claude determines when and how much to think. To turn off up-front thinking, which is the thinking that comes ahead of the response, send the `between_tools` type at `high` effort or below:

```json
{
  "model": "claude-sonnet-5-5",
  "max_tokens": 1024,
  "thinking": {"type": "between_tools"},
  "output_config": {"effort": "medium"},
  "messages": [{"role": "user", "content": "Hello, Claude"}]
}
```

Two mistakes are easy to make here. The `between_tools` type takes no other field, so keep `type` alone in the `thinking` object. Also avoid `thinking: {"type": "disabled"}`, because the Claude API returns a 400 error for that type on Claude Sonnet 5.5.